**Q: Where are the docs for the Claude Platform Compliance API?**

They are on the Anthropic Trust Center. When Anthropic announced on March 30, 2026 that the Compliance API was available on the Claude Platform, it directed readers to the documentation there to learn more. The Compliance API is the interface that gives admins programmatic access to audit logs across their organization. Reading the Trust Center documentation is separate from turning the API on, which you arrange by contacting your Anthropic account team.